To save time after failures, a visual-effects studio's archiver stores a bookmark for each half-read transcript in a database. A 503 stopped one read on Friday, and the plan for Monday is to continue from the bookmark.

That bookmark is a `page` cursor from the Compliance API local session messages endpoint, which serves transcripts of sessions run on users' machines. Such cursors expire 24 hours after the first page of the walk (the series of paged requests through one session). The clock starts at the first page, not at the moment the cursor was saved, so Friday's value has expired by Monday.

When returning to a session on a later run, the archiver should store only the session ID and restart with no `page` parameter:

```text
GET /v1/compliance/apps/sessions/local/{session_id}/messages
```

Immediate retries with backoff are different: they keep the same `page` value.